Agronomists at a seed breeding company upload trial reports and planting schedules to Claude chats and projects. A developer keeps a shared spreadsheet where people note which classification tag each uploaded document carried, and half of the rows are blank.

The spreadsheet can be retired. The Compliance API Activity Feed shows the Microsoft Purview sensitivity labels (MIP labels) of files that members upload to a chat or a project. The developer reads the feed with a Compliance Access Key or an Admin API key that has the `read:compliance_activities` scope:

```bash
curl --fail-with-body -sS \
  "https://api.anthropic.com/v1/compliance/activities?limit=100" \
  -H "x-api-key: $ANTHROPIC_COMPLIANCE_ACCESS_KEY" \
  -H "anthropic-version: 2026-10-21"
```

File names are a separate matter. As of September 24, 2026, the `filename` field on file activities is always `null`, an empty string, or omitted, so the report can't take names from the feed.